**The `Prompt cache (main)` line in Claude Code's `/usage`**

`/usage` gives a per-session summary of prompt caching in Claude Code. Once the main conversation has produced its first response, the Session block gains a `Prompt cache (main)` line with three pieces of information: the session's hit ratio, its miss count, and whether the cache is warm right now. The `prompt_cache` object exposes the same numbers to a status line script. Claude Code v2.1.251 or later is required for both the line and the object.

```text
/usage
```